**`#filesystems-wg` on Discord**

`#filesystems-wg` is the Discord channel of the Model Context Protocol (MCP) Filesystems Working Group. That group exists to align MCP Resources with general filesystem semantics and to produce one or more Extensions Track SEPs (MCP proposals) that apply those semantics consistently. The group's charter names the channel under its operations, next to the working session.